After copying her Claude Enterprise history to the new desktop setup, Mei finds her own chats and her "Spring Catalog" project. The "Brand Voice" project that her manager Oskar created is missing.

That is expected. The import into Claude Desktop on 3P, which is Claude Desktop running on a third-party inference provider, brings over the user's own data only: their chats, projects, and project instructions. Other users' content isn't included. Oskar, as the creator, has to import "Brand Voice" himself, and it then lives on his computer, because projects aren't shared between users in Claude Desktop on 3P.

For her own projects, Mei has two things to do. She reviews and accepts each project's instructions before they take effect. If a project with the same name already exists, she chooses "Merge into existing" or "Keep separate." She should check each project after the import.